**Drags and mouse presses count as clicks to review (Python)**

Reviewing keystrokes alone leaves the mouse unsupervised. In Claude's Python SDK computer toolset (beta), eight tools make up the click group, and it includes the drag and the separate press and release tools. To have your `confirm` approval function prompt a person for these as well as for the three keyboard tools, assign the union of both sets to `ASK_FIRST`, the set of names that it prompts for:

```python
KEYBOARD = {"type", "key", "hold_key"}
CLICKS = {
    "left_click", "right_click", "middle_click", "double_click",
    "triple_click", "left_click_drag", "left_mouse_down", "left_mouse_up",
}
ASK_FIRST = KEYBOARD | CLICKS
```

TypeScript code spells the union `new Set([...KEYBOARD, ...CLICKS])`.